# Skills and delegated work in Claude Code

Claude Code can hand a task to a subagent, a separate agent that carries out the work. What the subagent knows at the start depends on how it was started. Ordinarily it begins with a fresh, clean context, so the skills that were invoked earlier in the main conversation are not part of what it sees. A fork is the exception, as it starts from a copy of the conversation. A fresh start doesn't cut the subagent off from skills altogether: if it has the Skill tool, it can find skills and invoke them.

Preloading is the way to put a skill in front of a subagent from the beginning, and it separates the two kinds of agent. Built-in agents, Explore and Plan among them, don't preload skills. A custom subagent, one that you define yourself, can list skills to load at startup in the `skills` field of its agent file.

Three situations favor a custom subagent with preloaded skills. The first is a task that should be delegated in isolation and needs particular expertise. The second arises when subagents have different jobs and therefore need different skills, as a frontend reviewer and a backend reviewer do. The third is a standard that should be enforced in delegated work without relying on what a prompt happens to say.

Such a setup can belong to a whole team. A project's `.claude` directory holds agents, hooks, skills and settings together. Because the directory is version-controlled, the agent definitions and the skills they list travel to teammates through normal Git workflows.